**I thought Plugins API calls had to include the `ce-plugins-2026-09-01` beta header. Which headers does archive validation really need?**

On Validate Plugin Marketplace Archive (`POST /v1/organizations/plugin_marketplaces/validate_archive`), `anthropic-beta: ce-plugins-2026-09-01` is accepted but optional. If you omit it, `anthropic-version` becomes required. Anthropic's reference example takes that route, with no beta header at all:

```bash
-H 'anthropic-version: 2026-10-21' \
-H "Authorization: Bearer $ANTHROPIC_API_KEY"
```

Authentication there is a bearer token in the `Authorization` header, and the key has to be an Admin API key with `read:plugins` or `write:plugins`. Only Claude Enterprise organizations can call the endpoint; Claude Platform (Claude Console) organizations and organizations with HIPAA readiness enabled cannot.